**`--load-max-regression` and the baseline report**

`--load-max-regression` turns the MCP Inspector's baseline comparison from a report into a gate. With `--load-baseline` alone, a load run prints the comparison on stderr after the summary, one line per figure, and does nothing more; `--quiet` drops those lines. Add `--load-max-regression` with a budget such as `10%`, and any figure worse than the saved summary by more than that budget makes the run exit `10` with the code `load_regression`. Absolute thresholds, such as `--load-max-p99`, are judged before the regression check.